**Q: Where do I hook Claude Cowork up to our company's tools? I'm also a little nervous about it deciding for itself what it can touch.**

Open Cowork and go to Customize → Connectors. Connectors are the links that let Claude Cowork work directly with your systems, and Cowork is more powerful when it has them. For data work, examples include Databricks for running SQL against the lakehouse, Microsoft 365 for Teams and email, and Snowflake for direct warehouse queries.

As for your concern, permissions and access are under your control as the user.